Three people at an online shop, a marketer, a web developer and a finance analyst, are planning a pricing page update in a small private Slack conversation. They want Claude's help with a checklist and don't want to create a channel for such a short project. The analyst asks whose account would pay and whose tools Claude would use.

A group DM with Claude Tag, which is Claude working in a Slack workspace, is meant for shared work among a few people without a channel. In a group DM, Claude uses the access an admin set for the workspace and the organization, and the work bills to the organization. This differs from a one-to-one DM, which runs on the user's own claude.ai account and connectors. Any of the three can send:

```text
@Claude draft a rollout checklist for the pricing page change.
```